**Q: How much of Claude Managed Agents can I explore from the Console? I'd like a starting point and some visibility before committing engineering time.**

The Console helps with both. For a starting point, it offers quickstart templates for Claude Managed Agents (beta), each identified by name. For visibility, its session viewer lets you inspect a session without writing any code. The viewer shows four things: the transcript, per-tool stats, cost and threads.

When one moment in a session deserves attention, append a query parameter to the session viewer link:

```
?event={event_id}
```

Replace `{event_id}` with the ID of the event, and the link opens at that event, which is handy in a bug ticket or a review comment.